**Q: My Claude Code marketplace lists a plugin at `./plugins/formatter`, and the repo has several git submodules. How does it decide which ones to pull?**

In Claude Code v2.1.295 or later, a plugin in a subdirectory causes a submodule to be fetched in three cases:

* The plugin is inside the submodule, meaning the submodule is `plugins/formatter` itself or a directory above it, such as `plugins`.
* The submodule is inside the plugin, anywhere under `plugins/formatter`.
* A symbolic link committed to the repository has its target in the submodule.

There are exceptions in both directions. Claude Code fetches every submodule when it can't tell which ones hold plugin files, such as when it can't read `.gitmodules`. It fetches none when the marketplace is added with `--sparse` or its marketplace source sets `sparsePaths`. Without a sparse checkout, versions before v2.1.295 fetch every submodule.